Claude for Small Business is Anthropic's set of connectors and ready-to-run workflows for small business owners. In a new release, Anthropic announced that it includes 43 workflows and 27 new integrations with tools that small businesses already use. Among the named tools are Shopify, Salesforce, TikTok, Atlassian, Zoom, Xero, Gusto, Square, Stripe and Zapier. According to Anthropic, the added workflows extend Claude from running the back office to growing the business.